Cache writes and cache reads are billed separately under prompt caching on Claude Opus 5. A 5-minute cache write is $6.25 / MTok (per million tokens), a 1-hour cache write is $10 / MTok, and a cache read is $0.50 / MTok. These rates are specific to `claude-opus-5`, and the model also has a size floor: the minimum cacheable prompt length is 512 tokens.